Pratham's Claude-powered Anytime Testing Machine, a practice assessment system, completed more than 1,500 student assessments across 20 schools, according to the Claude customer case study on Pratham. The nonprofit planned to expand it to hundreds of thousands of students across India. Separately, Pratham's Second Chance program, which was serving 15,000 women preparing for the grade 10 exam, planned to migrate fully to the Claude-powered pipeline by the end of 2026.